A father buying a winter coat for his son has a store coupon, and his credit card gives a discount too. He worries that going through a rewards link would cancel one of those savings and leave him no better off.

For the Paybooc plugin, which is listed in the Claude marketplace and suggests Paybooc Shopping Rewards links to partner online stores, the listing answers this: "Rewards stack with store discounts, coupons, and card discounts for extra savings." Stacking means that the reward is added to the other savings, so by Paybooc's account he need not choose between them.

A condition comes with the claim: "Eligibility and payout follow partner terms." The partner's terms decide whether the coat order qualifies and how the reward is paid, so those terms are what he should read before counting on the reward.